Priya runs IT for a robotics lab whose engineers use Code sessions in Claude Desktop on remote build machines over SSH. On a few of those machines the sandbox fails to come up, and she wants to decide centrally how the app reacts.

The managed configuration key for this case is `sshHostSandboxUnavailable`, which arrived as a Beta key in Claude Desktop v6.28899.2 (2026-11-19). It is an enum that sets what happens when the sandbox cannot start on an SSH host, and it takes one of two values: `warn` or `refuse`. For plist or registry deployment through MDM, Priya uses the key name as written. In JSON, for non-MDM users or Bootstrap, it sits under `codeSurface`:

```json
{
  "codeSurface": {
    "sshHostSandboxUnavailable": "refuse"
  }
}
```

She should update every device before putting the key in a device profile, since older versions on Linux and Windows can refuse such a profile.